Someone who has a brand name and a color palette and wants a matching vector symbol and wordmark can find a plugin for that job in the Claude marketplace. It works from the name and the palette, draws both pieces, and stores them in the person's MegaScenes library. The plugin is called Logo Generator, and its listing labels it a "brand mark studio."